Lucía comes back from lunch to find her migration workflow has exited. The trial translations are gone, the porting rules are unchanged, and a list of proposed edits is waiting. She wonders if something crashed.

This is how Round 1 of the stress-test prompt in Anthropic's Claude Code Migration Kit, `prompts/03-stress-test.md`, is meant to end. The agents never edit the rulebook. They queue each proposed rule change with its evidence, then show her that amendment queue and the adherence findings, not the translations. Both workspaces, Translator A's worktree and Translator B's scratch directory, are deleted, with the deletions confirmed in the report, and the workflow exits.

Applying amendments is Lucía's act at the gate. The workflow exits instead of pausing because the kit's CLAUDE.md rule 3 forbids waiting mid-run for the human. No fan-out starts until she signs off.